**An old list entry can grant the wrong repository**

Claude can end up with access to a repository that nobody intended to share if a months-old copy of a Claude Tag Bundle's repository list is resent. Names change on GitHub, and a freed name can be picked up by something else. Usually the beta Claude Tag API, open only to Claude Enterprise organizations, rejects the outdated entry. In some cases where the name has been reused, though, it accepts the entry and grants access to whatever now holds that name. An entry that went stale this way is called a former name.